A platform engineer at a game studio connected the internal build gateway to Claude Tag yesterday. Today the developers report that Claude acts as though the service doesn't exist, and he is about to start reading token logs.

Two basic checks come first when troubleshooting a connection made through Claude Tag's **Federated agent access** (a gateway, AWS role, Google Cloud identity, or authorization server), and neither has anything to do with federation itself. First, he confirms that the connection applies to the channel where the developers are asking. Second, because this connection is a gateway, he confirms that the scope's custom instructions name the gateway's address. That address in the instructions is how Claude knows the gateway exists. He should also run his test in a new thread. With those confirmed, console messages and gateway rejections are the next place to look.